**Special errors when archiving a federation issuer**

*I'm adding error handling around the call that archives a workload identity federation issuer. Is there a named error code beyond the usual HTTP errors, and where would I read it?*

Yes, there is one. Besides the general HTTP errors that any Claude API method can return, the beta Archive Federation Issuer endpoint (`POST /v1/organizations/federation_issuers/{federation_issuer_id}/archive`) can return `sandbox_egress_restricted` with HTTP status 403. The code is the value of `error.details.error_code` in the response body, so inspect that field when you get a 403. Your handler should also cover the HTTP 400 rejection, which happens when a live (non-archived) federation rule still references the issuer.